**Q: I'm poking around the clinical-trial-protocol skill from anthropics/healthcare on GitHub. Where does it get the structure for the protocols it writes? Is there one fixed template file it points at?**

A: It does not name one fixed template file. The skill, which Anthropic publishes to generate clinical trial protocols for medical devices or drugs, treats any `.md` files in its `assets/` directory as template files. Those markdown files serve as a reference for how a protocol should be structured and as guidance on its content. The skill's instructions say the system detects the available templates automatically and uses them dynamically, so the templates it draws on are whichever `.md` files are present in `assets/`.